A personal-finance course for teenagers needs a bot that gives clean answers without scratch arithmetic cluttering the chat bubble. The developer had been trimming the working out with string matching.

Thinking in the Messages API keeps the two apart already. Take this question: a $120 jacket is 25% off, there is a $15 coupon, and tax is 8%, so which should apply first? Claude compares both orders in a thinking block. Discount first gives $75.00, and coupon first gives $78.75. Then, in its own text block, Claude says to apply the discount first and pay $81.00.

With `claude-opus-5-6` and `thinking={"type": "adaptive"}` in Python, the thinking block comes back with a signature and blank text, since the text is hidden by default. The bot displays only blocks where `block.type == "text"`, and the string matching can go.